**Keeping Python Agent SDK sessions in S3, Redis or Postgres**

A developer who wanted sessions from the Claude Agent SDK for Python kept in S3, Redis or Postgres had a reference adapter for each backend starting with version 0.1.64. Installing the package did not provide them, because the wheel left them out and they were meant to be copied into a project as files. Storage layouts differed: JSONL part files for S3, RPUSH/LRANGE lists with a zset index for Redis, and jsonb rows accessed through `asyncpg` for Postgres. These copy-in `SessionStore` adapters were placed under `examples/session_stores/`.